# Should a Haiku workload move up to Claude Sonnet 5.6?

An application that calls a Haiku model through the Messages API pays a higher price per token on Claude Sonnet 5.6, whichever Haiku version it leaves. The rest depends on that version.

**If the application runs Claude Haiku 5.5,** look for three things. Any request that turns thinking off must change, because Claude Sonnet 5.6 doesn't allow thinking to be disabled. Forced tool use (a tool choice of `any` or `tool`) returns an error. So do edits to earlier turns, meaning changes to anything that precedes a thinking block you send back.

**If the application runs Claude Haiku 4.5,** the list is longer. Claude Sonnet 5.6 has thinking on at all times, including for requests that never mention it. Thinking budgets, sampling parameters (`temperature`, `top_p`, `top_k`), prefilled assistant turns and forced tool use all return errors. Cost rises on two fronts: each token is priced higher, and the same text yields about 30 percent more tokens.

**If requests pass through a framework or gateway** that adapts them by model ID, confirm that the installed release recognizes `claude-sonnet-5-6`. A release that doesn't might send settings the model rejects.

**If the amount of work is still unclear,** ask Claude for an inventory that changes nothing:

```text
/claude-api list what breaks moving to claude-sonnet-5-6. Don't edit code.
```

Once the decision is made, `/claude-api migrate this project to claude-sonnet-5-6` carries out the migration of the existing project.